**Wiping a test install back to empty**

After a week of experiments on a warehouse inventory bot, an engineer has dozens of junk agents and sessions. He stopped his self-hosted Claude Managed Agents stack, started it again, and found everything still there.

An ordinary `docker compose down --remove-orphans` keeps the data of this Docker Compose development stack. Permanently erasing agents, sessions, and their files takes two commands, which delete the database first and the session volumes second:

```bash
docker compose down --remove-orphans -v
docker volume rm $(docker volume ls -q --filter label=cma-server.project=cma-server)
```

The `-v` flag makes the first command delete the database. The second finds the volumes that hold sessions' files by their label and removes them. If he set his own Compose project name, he must first export it as `COMPOSE_PROJECT_NAME` and put it after `project=`. Without those changes, the commands can delete another stack's data.